**A skipped note and a reply with nothing to print**

A support agent on Claude Opus 5.6 shows two odd symptoms. First, a handoff note inserted as a system message directly after tool results seems to go unnoticed. The model might ignore such text, and the remedy is an opening line that introduces what follows. Second, after the model sends its answer with a tool that messages the user, the loop finds nothing to display. In that situation the response to the tool result might contain no `text` block, so the code has to test for one first. Both are Claude Opus 5.6 behaviors around tool results.